While moving a recipe site's bulk ingredient-tagging job to a beta feature, a Java developer types "Beta" into the IDE's class search, hoping to find the builder for submitting the job. The search offers result types, and nothing for building the request.

The params classes in the Claude Java SDK carry no `Beta` prefix. For the Message Batches API, which processes Messages API requests asynchronously, the beta versions keep the names `BatchCreateParams` and `BatchResultsParams`. Their package is what sets them apart: `com.anthropic.models.beta.messages.batches`.

```java
import com.anthropic.models.beta.messages.batches.BatchCreateParams;
import com.anthropic.models.beta.messages.batches.BatchResultsParams;
```

These are the classes to use with `client.beta().messages().batches()`. The prefix that the developer expected does exist on the result side, where the types are `BetaMessageBatch` and `BetaMessageBatchIndividualResponse`.